`client.files.retrieveMetadata`, `client.files.delete` and `client.files.download` each accept the file ID as a plain string in the Claude API TypeScript SDK. One variable can therefore serve all three Files API calls:

```typescript
const fileId = "file_011CNha8iCJcU1wXNR6q4V8w";

const meta = await client.files.retrieveMetadata(fileId);
const response = await client.files.download(fileId);
await client.files.delete(fileId);
```

The first reads the file's metadata, the second fetches its content, and the third removes it. They need SDK 0.119.0 or later and no beta header. The Files API isn't available through Amazon Bedrock or Google Vertex AI.